C# developers who want Claude through a Google Cloud project, on the service that Anthropic operates, add a package with `dotnet add package Anthropic.GoogleCloud`, taking the latest release. This targets Claude Models on Google Cloud (Anthropic managed). A `using` directive then makes the beta client available, and the class to instantiate is `AnthropicGoogleCloudClient`:

```csharp
using Anthropic.GoogleCloud;
var client = new AnthropicGoogleCloudClient();
```